**We're sketching the architecture for a tutoring chatbot on Claude whose sessions last for hours. What's the standard way to keep the history manageable?**

Start with server-side compaction. For most use cases on the Claude API, it is the primary strategy for managing context in long-running conversations, so an ordinary extended chat like yours is the situation it serves.

Context editing is a separate feature, in beta behind the header `context-management-2025-06-27`, meant for specific scenarios where you want finer-grained control over exactly which content is cleared. Its server-side strategies remove particular things: old tool results or thinking blocks from earlier turns. If the tutor later turns into a tool-heavy agent and you need to target stale tool output specifically, that is when context editing becomes the better fit.